**The four scoping points of competitive-analysis**

The `competitive-analysis` skill in anthropics/financial-services scopes a deck on four points:

- **Scope:** a single target company with competitors around it, or a multi-company side-by-side with no protagonist.
- **Competitor set:** exactly the companies the user names. If the user says "the usual suspects," Claude should propose a set and confirm it.
- **Audience and depth:** a quick read for someone already in the space or a full primer, which decides whether market sizing, industry economics and history are needed.
- **Investment context:** whether bull/base/bear scenarios and signposts are wanted. They are skipped for a strategic review rather than an investment thesis.